**Q: I'm signing up for Claude for the first time and it's asking for my phone. What am I supposed to do here?**

Enter a phone number from one of Claude's supported locations, meaning the places where Claude is available. Claude asks for this when you first create an account, and it sends a verification code to that number by text message. When the text arrives, type the code into the box on the screen and click "Verify code." That click finishes both phone verification and account creation, and you can begin chatting with Claude afterward.